To record a project's facts and guardrails for the Harness Loop plugin by Thinh Le, a developer runs one command from within that project. The plugin's marketplace listing notes a second effect: Codex setup for the project happens in the same step. The command that does both is:

```
npx @thinhledev/harness init
```